Comparing a change with a team's coding standards and style guides requires a knowledge base connector in Anthropic's Engineering plugin. Tying review findings to related tickets, and verifying that a pull request addresses its stated requirements, requires a project tracker connector instead. These conditional steps are part of the code-review skill in anthropics/knowledge-work-plugins, where the two tools appear as the placeholders `~~knowledge base` and `~~project tracker`.